Starting up the Zoom Meeting SDK in a Windows app begins with five settings in the example from the partner-built Zoom plugin's `zoom-meeting-sdk-windows` skill. Under `using namespace ZOOM_SDK_NAMESPACE`, an `InitParam` gets `strWebDomain` and `strSupportUrl` set to `L"https://zoom.us"`, `emLanguageID` set to `LANGUAGE_English`, and both `enableLogByDefault` and `enableGenerateDump` set to true. Any returned `SDKError` other than `SDKERR_SUCCESS` is treated as failure. The function that receives the filled structure is `InitSDK`:

```cpp
SDKError err = InitSDK(initParam);
```